**Claude Design moves into Claude**

Claude Design, which had a standalone site at claude.ai/design, has moved into Claude. Anthropic announced the move in the changelog entry that took Claude Design, Claude Docs, and Claude Slides out of beta and made them available on every plan, including Free. Anthropic said that the standalone site stays up until December 14, 2026.